**A missing string format and an extra keyword in the sent schema**

Two differences may show up when you compare your own schema with the one sent to Claude for structured outputs. A string format that isn't on the supported list is gone, and every object now has `additionalProperties: false`, whether or not you wrote it. Each change is a regular step of SDK transformation, which most SDK helpers apply to schemas that use unsupported features. The Java SDK is the exception and performs no transformation.